**Placing footnote markers beside the right words**

When an answer blends two documents, readers need to see which words came from which. The Claude Messages API makes that possible by splitting the assistant's reply into several `text` blocks. A `claude-opus-5-6` reply might cite your first `search_result` block (`search_result_index` 0) in its opening block, follow with an uncited transitional phrase, and cite the second result (index 1) afterward. To position markers, iterate over the assistant's `content` and read the `citations` array on each block that has one.